An engineering manager at a corporate training firm is deciding which platforms to ship a meeting client on. Trainers must be able to divide attendees into smaller groups, so he wants to know where that works completely and where it doesn't.

The Breakout Rooms reference in the Zoom plugin (in Anthropic's knowledge-work-plugins repository) lists support for breakout rooms, Zoom's feature for splitting participants into groups, by platform:

| Platform | Support | Notes |
|---|---|---|
| Web SDK | Full | Complete API |
| iOS SDK | Full | Creator + Admin helpers |
| Android SDK | Full | Creator + Admin helpers |
| Windows SDK | Full | Controller interface |
| macOS SDK | Full | Controller interface |
| Linux SDK | Limited | Basic functionality only |

Five platforms have full support, though they expose it differently: the mobile SDKs use helpers and the desktop SDKs for Windows and macOS use a controller interface. A Linux client would get only basic functionality.